`BetaComplianceReviewCase` is the object that represents a compliance review case in the beta part of the Claude API. A case is a record of an organization's messages that Anthropic flagged and then sent to that organization to review. The object identifies those messages by ID only, and the content of the messages is not part of it. The Respond to Review Case endpoint, `POST /v1/compliance/review/cases/{case_id}/respond`, returns an object of this type.